Several checks must pass together before anyone can assume the ingest, read, maintenance, media-erasure or verify role on a customer-held Enterprise Frontier Safeguards (EFS) S3 bucket. The caller has to sit in AWS account 804820989669, belong to Anthropic's AWS organization (tested with `aws:PrincipalOrgID`), and have an ARN fitting `arn:aws:iam::804820989669:role/anthropic-storage-broker-*`. It also has to present the expected `sts:ExternalId` and one of the role's permitted `sts:SourceIdentity` values. Anthropic's CloudFormation template puts these conditions in each role's trust policy, in the statement `AnthropicRolesAssumeWithExternalIdAndPurpose`.